`slsaprovenance1` is the attestation type given to `cosign verify-attestation` to check the provenance of a Claude Enterprise MCP tunnel artifact. `cosign verify` handles the signature. Both commands run on cosign 3 or later with the same two certificate flags, and `$REF` is the artifact's reference by digest. If the signing identity changes, take the new regexp value from the MCP tunnel releases page.

```bash
set -- \
  --certificate-identity-regexp '^https://github\.com/anthropics/(mcp-gateway|tunnel)/\.github/workflows/publish\.yml@refs/heads/main$' \
  --certificate-oidc-issuer https://token.actions.githubusercontent.com
cosign verify "$@" "$REF"
cosign verify-attestation --type slsaprovenance1 "$@" "$REF"
```